Priya, a junior developer at a logistics firm, has installed a migration tool on her lead's advice and is now looking for the command that starts it.

The tool is the AWS Transform plugin for Claude, and the way to use it is to ask Claude to perform a migration or analysis task. Its marketplace listing offers these example migration prompts:

- "migrate .NET Framework to .NET 8" starts a guided .NET modernization.
- "convert SQL Server to Aurora" plans and executes a database migration.
- "modernize my mainframe COBOL" transforms COBOL to Java.
- "move VMware to EC2" migrates virtual machines to AWS.
- "upgrade Java to version 21" upgrades language and SDK versions.

Priya's assignment is a shipment-tracking service on an old Java release, so she types "upgrade Java to version 21".